**Beginner question: at which moments in a turn can Claude stop and think when it's using tools?**

That depends on whether thinking is interleaved, which is the term for thinking placed between tool calls. Without interleaving, there is a single moment: Claude thinks once, at the start of its turn.

With interleaving, every tool result opens another opportunity. Suppose Claude Opus 5.6 looks up a product and then its supplier. It can think at the start, think again after the product record and before the supplier call, and think once more after the supplier record and before the final answer.

Those later rounds are possible rather than guaranteed, because interleaved thinking is part of adaptive thinking and Claude determines which results need more thought. The Messages API has it on by default, and Managed Agents has it always on.